The Jaz Accounting plugin, listed in the Claude marketplace, names ten invoice tools in a row on its page. They are `list_invoices`, `search_invoices`, `get_invoice`, `create_invoice`, `update_invoice`, `delete_invoice`, `pay_invoice`, `finalize_invoice`, `apply_credits_to_invoice` and `download_invoice_pdf`. Directly after them, the listing shows `list_bills`, a tool for bills. These tools are among the 358 operations that the listing says are reachable through the plugin.